**Our coding assistant runs on the Claude Messages API and needs to execute terminal commands. Must I design a custom tool for that, or does Anthropic ship one?**

Anthropic provides one: the bash tool. You enable it with a single entry in the `tools` list, using the current version, `bash_20250124`. With the Python SDK:

```python
client = anthropic.Anthropic()

response = client.messages.create(
    model="claude-opus-5-6",
    max_tokens=1024,
    tools=[{"type": "bash_20250124", "name": "bash"}],
    messages=[
        {"role": "user", "content": "Run the test suite in this project."}
    ],
)
```

With that entry present, Claude can reply with a `tool_use` block naming a shell command. The bash tool is a client tool, so your application executes the command in its own bash session and returns the output to Claude in a `tool_result` block.